Months ago, a fintech startup's CTO gave a service account an explicit membership in the organization's default workspace. Now he wants to undo it and expects the account to disappear from that workspace entirely.

The tool for the undo is Remove Workspace From Service Account in the Claude API's beta organization API, `DELETE /v1/organizations/service_accounts/{service_account_id}/workspaces/{workspace_id}`, called with an `org:admin` OAuth access token (Admin API keys are not accepted). The result differs from what he expects. Deleting an explicit default-workspace row makes the service account revert to its implicit `workspace_user` membership, so it stays in the default workspace.

A second DELETE will not finish the job either. Against the implicit default-workspace membership, the call returns 200 but does nothing, and the membership persists.